**When a demand letter gets the longer interview**

The `/demand-intake` skill, part of the litigation-legal plugin in Anthropic's claude-for-legal repository, gathers context before a demand letter is drafted. Eight core questions are always asked. A second set, the strategic block, is added when any one of four conditions holds:

1. The demand type is `cease-desist`, `breach-cure`, `employment-separation` or `preservation`.
2. The dollar value of the desired outcome reaches or exceeds the medium-severity band in the risk calibration of the practice's CLAUDE.md configuration file.
3. That file's landscape shows the counterparty to be a customer, competitor or frequent adversary.
4. The user passed the `--full` flag.

Numbering continues from the core, so the six strategic topics run from 9 to 14: leverage and BATNA (the best alternative to a negotiated agreement), downside tolerance, tone posture, settlement-communication posture, privilege filters, and admission and accord-and-satisfaction risk.

A triggered block is not compulsory. Claude is instructed to lay out three options: Answer now, which walks the whole block in about 5-7 minutes; Answer partial, covering only what the user feels prepared for; and Skip, which goes ahead on the core answers alone. The prompt also warns that most of the pre-writing value sits in the strategic block and that a thinner draft results from skipping it.

The heuristic does not have the last word on materiality. The saved intake.md closes with a Materiality assessment that holds the auto-heuristic's verdict beside the user's own call of material, immaterial, or TBD at post-send. Before that come a work-product header, a status (`intake`, `ready-to-draft`, `drafted`, `sent` or `closed`), then Posture, which the draft skill reads, Parties, Triggering event, Legal/contractual basis, Desired outcome, Deadlines, Prior outreach, Distribution, Strategic (if applicable) and a Seed documents table.